**Our async tool kicks off an expensive job. Once I've delivered the late result, is it safe to assume there won't be a duplicate call?**

Don't rely on that. With async tools on the Claude API, your loop can in rare cases receive a second call to the same tool, with the late result (the output you sent after first answering the call as running) going unused.

If a second run would cost money or change something, build the tool so a repeat call is safe. Rather than starting the work again, have it return the job that is already running, or that job's stored result if it has finished. For example, when job 12 is in progress and the same call arrives again, answer with job 12 instead of launching another.